**A realistic fixture for testing a Bundle host viewer**

Fatima is writing unit tests for a page that displays a Claude Tag Bundle's host entries. She needs a believable sample entry and does not want to make up values.

The documented example for List Bundle Domains, a beta Claude API endpoint, supplies one. That Bundle Domain has the action `allow` and matches the host `example.com`, the methods `GET`, `HEAD` and `OPTIONS`, the path pattern `^/docs(/|$)` and port 443. Its `condition` is null and `read_only` is false.

```json
{
  "action": { "type": "allow" },
  "match": {
    "condition": null,
    "hosts": ["example.com"],
    "methods": ["GET", "HEAD", "OPTIONS"],
    "path_patterns": ["^/docs(/|$)"],
    "ports": [443]
  },
  "read_only": false
}
```

These are the relevant fields of that entry. The sample shows that an entry can name methods, paths and ports along with the host, so Fatima tests that her page renders each list and copes with the null `condition`.